Whether a client received advice as readable `text` or as `encrypted_content` makes no difference to prompt caching for the executor model in the Claude API's beta advisor tool. In both cases the executor, which consulted the stronger advisor model, has the plaintext advice in its prompt. A later request can put a `cache_control` breakpoint after the `advisor_tool_result` block and get a hit, as with ordinary content. This layer is executor-side caching, and it operates independently of advisor-side caching.